"Will it make the first answer faster or not?" asks the product manager of a structural-load calculator chat that runs on Claude Mythos Preview with extended thinking (`thinking.type: "enabled"`). The developer has proposed loading the long reference tables at startup.

The accurate answer is that it may or may not. A Claude API prompt cache pre-warm uses `max_tokens: 0`, which rejects `thinking.type: "enabled"`, so the warm-up cannot match the real requests. Caching is a prefix match, and thinking settings are rendered into the prompt. Whether the warmed entry remains usable depends on where the model renders the thinking configuration, and Anthropic's documentation does not state that for each model. The same uncertainty holds on Claude 4.6 and earlier models, the only others that accept the setting.

The developer can settle it by sending the warm-up without that setting and checking `cache_read_input_tokens` on the first real request.